The 1099 prep package is Path 2 of the tax-season-organizer skill in Anthropic's Small Business plugin. Its seven sections run in this order: header, summary, 1099-NEC candidates table, missing W-9 action list, near-threshold table, payment processor note, and next steps checklist. The header is an H2 (second-level heading) reading "1099 prep list" with the tax year. Its subline carries the prepared date, "For review by your accountant," and "Not tax advice."